**Prompt review: a request for launch graphics in Claude Design**

Claude can lay out designs and draft copy in a company's brand, such as launch graphics, campaign briefs and results decks, when it has the brand guidelines and approved wording. This review assumes both are in the project's files. The request uses Claude Design, which works in any chat with Claude and opens the design beside the conversation.

Draft request:

```
Make some launch graphics for our fall release.
```

**Comment 1: name the formats.** A single design can hold several artboards on one canvas, so list each one you need.

**Comment 2: point to approved wording.** Say which text is approved and which file holds it, and ask for citations so each item can be traced.

**Comment 3: expose the gaps.** Ask Claude to separate its own words from yours and to mark missing material instead of filling it.

Revised request:

```
Lay out the launch graphics for our fall release as one design that follows our brand guidelines, with three artboards: a LinkedIn square, a LinkedIn wide image, and a US Letter one-pager for sales.

Use the quote and numbers marked approved in q2-customer-story.docx, with the customer's name and title, and the product line from approved-lines.md word for word. In your reply, cite the paragraph or line each one came from.

List any assumptions you made, including any wording that is yours. Where an artboard needs something those files don't have, say so on the artboard and leave the space empty.
```

The citations let a reviewer trace each point, and the assumptions show where context may be missing.